If a `wag` credential made with the `ant` CLI lacks the OAuth scopes you supplied, look at how the `auth` object was passed. Some `ant` releases discard `scope` from standard input and give no warning. Since the field is immutable, correcting it takes a replacement credential. For workload authorization grants, the Claude Managed Agents beta on the Claude API that's available by request, the safe route is the `--auth` flag:

```bash
ant beta:vaults:credentials create \
  --vault-id vlt_011CZkZDLs7fYzm1hXNPeRjv \
  --display-name Tickets \
  --auth '{type: wag, mcp_server_url: "https://mcp.example.com/mcp", scope: "tickets:read"}'
```